After a long afternoon of upgrading a warehouse application with Claude Code, Devon checks his repository's history and finds no new entries, although fresh files sit in two folders. He wonders whether something failed to save.

Nothing went wrong. The commands of Anthropic's Code Modernization plugin for Claude Code never commit to the user's repository. They write their results to `analysis/<name>/` and `modernized/`, and Devon commits `analysis/` and `modernized/` himself. Those files hold the plugin's state, which lives in files and not in chat.

One piece does get a history of its own. In an uplift, the plugin's path for moving to a newer version of the same technology, the working copy receives its own local history. That history exists so that there is a reviewable diff of what the uplift changed.